**Questions and answers on the international-expansion skill**

*What is it?*
It is a reference skill in the Employment Counsel Plugin (employment-legal) of Anthropic's claude-for-legal GitHub repository, described as an implementation-planning framework for international hiring. Its coverage includes decision framing for EOR (employer of record) versus a legal entity, cross-functional triggers for tax, finance and HR, structured briefing requests for outside counsel, and a persistent gap tracker.

*Can it help a company decide whether to enter a country?*
That is outside its scope. The skill assumes that the decision to expand has been made, and it says of itself that it is not a "should we expand?" framework.

*Does it hold the employment rules of particular countries?*
It does not. Substantive rules change often and vary by role, headcount and industry, so the skill avoids a stored reference table and sends each country through a briefing to outside counsel.

*Do in-house users need to pick a matter?*
By default they do not. Matter workspaces, which give each matter its own folder and context, are disabled by default for in-house users, and practice-level context is used instead.

*What happens when workspaces are enabled but no matter is active?*
The skill has Claude ask which matter the work is for, and the user can either run the switch command or say `practice-level`:

```
/employment-legal:matter-workspace switch <slug>
```

*Where do a matter's outputs go, and can other matters be consulted?*
They are written to `~/.claude/plugins/config/claude-for-legal/employment-legal/matters/<matter-slug>/`. Reading another matter's files is barred unless `Cross-matter context` is set to `on`.